**Decision guide: choosing how to use `/oc-status`**

In Anthropic's claude-for-legal repository, the litigation-legal plugin offers `/oc-status` for drafting status-request emails to outside counsel. These cases cover when to run it and what kind of draft to expect.

**If you want a regular weekly round,** set a recurring reminder to invoke `/litigation-legal:oc-status`. Monday morning on a calendar is the skill's own example. Weekly use is the design, but the plugin ships without the scheduled-tasks integration that automated scheduling requires.

**If you need drafts outside the weekly rhythm,** run the skill ad hoc. It is available at any time:

```
/oc-status
```

**If only one matter needs a status request,** pass its slug, the short identifier for the matter:

```
/oc-status --slug=foo
```

**If the matter's `matter.md` file says little,** expect a brief email that asks broad status questions. That file holds the matter's current posture and open questions, and the skill instructs Claude not to make up specific questions for which it has no basis.

**If your team writes very short emails,** the draft follows suit. No minimum template is enforced. House tone comes from `~/.claude/plugins/config/claude-for-legal/litigation-legal/CLAUDE.md`, and when that tone is "one line, first name, done," the draft honors it and skips the bulleted structure.

A short draft can therefore have either of two causes: sparse matter notes or a terse house style.